During the morning session, a day trader in Bandung sees one of her stocks jump. She wants to know how today's move compares with past months and what buy and sell orders are lined up. The Invezgo connector for Claude supplies both views for Indonesian stocks. Its marketplace listing names real-time and historical price charts, intraday data, the order book, the order queue and running trade. The historical charts address her question about earlier months, while the real-time charts, intraday data, order book, order queue and running trade address the current session. She can ask for them in plain English or Bahasa Indonesia. Every tool is read-only, and the listing states that the connector never places orders, so any trade she decides on is entered elsewhere. An active ADVANCE, PRIME, MAX or ELITE Invezgo plan is required.